**Timeline: the last steps of the test-driven example in "Scaling agentic coding across your organization"**

The appendix (Chapter 08) of Anthropic's guide "Scaling agentic coding across your organization" walks through test-driven development with Claude Code, an approach in which tests are written before the code they check. The sample project is a Python user authentication system. After Claude Code writes the tests and they fail because no implementation exists yet, the sequence continues as follows.

**Step 3: generate the implementation.** Claude Code produces `auth_system.py`, which contains the `AuthSystem` class. One method is deliberately left unfinished:

```python
def _send_reset_email(self, email: str, reset_token: str):
    """Send password reset email"""
    # In production, implement actual email sending
    # For now, this is a placeholder
    pass
```

The body is just `pass`, so the sample sends no email. Its comment defers real sending to production.

**Step 4: run the tests again.** The guide labels this the "green phase". The developer repeats the earlier command:

```
pytest tests/test_auth_system.py -v
```

The expected output is that all tests now pass.

**Step 5: refactor and enhance.** With a passing suite in place, the developer gives Claude Code a follow-up task, shown in the guide as:

```
claude-code --task "Review the authentication system for security improvements, add rate limiting for login attempts, and enhance error handling. Maintain all existing test compatibility"
```

The prompt contains three requests: a security review, rate limiting on login attempts, and better error handling. It also sets one constraint, which is that the changes must remain compatible with every existing test.